**Q: Half our fleet is still on an older Claude Desktop. I figure old builds just ignore keys they don't recognize, so can I push `autoModeRules` in the MDM profile today?**

Don't count on that for a device profile. When Claude Desktop v6.28899.2 (2026-11-19) added `autoModeRules` (Auto mode rules) and the Beta key `sshHostSandboxUnavailable` (what happens when the sandbox cannot start on an SSH host), its notes told administrators to update all devices before putting either key in a profile.

Older versions on Linux can refuse a profile that has any key they do not know. Older versions on Windows refuse a profile that has only such keys. The settings made in Setup then stop applying as well. Skipping unknown keys is what older versions do with served settings or a local configuration file.